**I wrote long multi-line descriptions for the tools in my MCP App view. Claude reads the whole thing up front, doesn't it?**

Not at first. When Claude lists a view's app tools, the tools your view registers for it to call, it receives each tool's name plus the first line of the description, capped at 200 characters. The remainder reaches Claude when it looks up that particular tool.

Make the opening line understandable without anything that follows. "Add an item to the shopping list that is open in this view." works because it states the action and its target in one short line. Details can go on later lines, as long as the first line doesn't depend on them.